**srt-proxy's requirements on a parent proxy**

`srt-proxy`, Anthropic Sandbox Runtime's standalone HTTP proxy, places duties on the upstream named by `--parent-proxy`. It hands the parent the destination host's name without resolving or checking it, so the parent must block private addresses. It verifies certificates on both hops, which means `NODE_EXTRA_CA_CERTS` must hold any private certificate authority the parent uses, whether for its own listener or to decrypt traffic. A parent that decrypts traffic sees the credentials supplied by the decider, the separate process that approves requests.